# How to create a memory with curl on the Claude API

A memory store on the Claude API holds memories, and each memory is a text document that lives at a path inside the store. The beta Create a Memory endpoint adds one. It needs an existing store, because the store's ID is part of the URL.

**1. Find the store ID.** The route is `POST /v1/memory_stores/{memory_store_id}/memories`, and `memory_store_id` is a value that begins with `memstore_`.

**2. Decide on the two body fields.** `path` is a string that says where the document goes, for example `/projects/foo/notes.md`. `content` is the UTF-8 text to store, typed as string or null. Sending `""` produces an empty memory.

**3. Send the request with the beta header.**

```bash
curl https://api.anthropic.com/v1/memory_stores/$MEMORY_STORE_ID/memories \
    -H 'Content-Type: application/json' \
    -H 'anthropic-version: 2026-10-21' \
    -H 'anthropic-beta: agent-memory-2026-07-22' \
    -H "Authorization: Bearer $ANTHROPIC_API_KEY" \
    -d '{
          "content": "content",
          "path": "/P"
        }'
```

**4. Read the response.** A 200 response carries a `BetaManagedAgentsMemory` object whose `type` is `"memory"`.

The returned `content` field will be `null` for the request above, even though text was stored. An optional query parameter named `view` controls whether the response includes the text, and create operations default to `basic`, which nulls the field. To have the stored text returned in the same call, add `?view=full` to the URL and wrap the URL in quotes for the shell.